In the US, people on any Claude plan can work with QuickBooks through a plugin on web and on desktop. Those terms, covering all plans, the US, and those two platforms, are the ones Anthropic's Claude changelog gives for Intuit QuickBooks in Claude, the plugin for categorizing transactions, reconciling accounts and managing bills.